**Making PDFs queryable for a Claude-backed LlamaIndex agent**

Before a ReAct agent can answer questions about Uber's and Lyft's 2021 10-K SEC filings, each PDF has to be loaded, indexed and exposed as a query engine. The Claude Cookbook's March 2024 Python notebook keeps the two companies apart, with one index and one engine per filing. Loading is handled by `SimpleDirectoryReader(...).load_data()`, indexing by `VectorStoreIndex.from_documents`, and the engine comes from `as_query_engine` with `similarity_top_k=3`.

```python
from llama_index.core import SimpleDirectoryReader, VectorStoreIndex

lyft_docs = SimpleDirectoryReader(input_files=["./data/10k/lyft_2021.pdf"]).load_data()
uber_docs = SimpleDirectoryReader(input_files=["./data/10k/uber_2021.pdf"]).load_data()

lyft_index = VectorStoreIndex.from_documents(lyft_docs)
uber_index = VectorStoreIndex.from_documents(uber_docs)

lyft_engine = lyft_index.as_query_engine(similarity_top_k=3)
uber_engine = uber_index.as_query_engine(similarity_top_k=3)
```